`NotRequired` marks optional keys when a TypedDict class serves as the `input_schema` of `tool()`, the MCP tool decorator in Claude's Python Agent SDK. Keys wrapped in it are left out of the schema's `required` list. The import depends on the Python version:

```python
# Python 3.11 and later
from typing import NotRequired, TypedDict

# Python 3.10
from typing_extensions import NotRequired, TypedDict
```

Python 3.10's `typing` module has no `NotRequired`, so both names come from `typing_extensions`, a package that the SDK installs on Python 3.10.